**What does a WSL Code session in Claude Desktop need when `allowedWorkspaceFolders` is set? My developer can't open her repo.**

Start with the folder. The session begins only in a folder that an `allowedWorkspaceFolders` entry names inside the WSL distribution, or somewhere below it. Entries of that kind begin with `/` or `~`, and in this context `~` refers to the home of the distribution's user. If her repo isn't at or under such an entry, the session won't start there.

Next, check packages: `bubblewrap` and `socat` must be installed in the distribution itself. Also note that versions before Claude Desktop 19.28495.1 refuse all WSL sessions while the key is set, and that a list sent by a bootstrap server or the Enterprise Admin Console requires `disableWslSessions` set to `false` in machine policy (`HKLM`).